**Whether to commit Managed Agents resource IDs**

Each person who runs the assistant-ui spreadsheet analyst quickstart creates a separate Claude Managed Agents agent and environment. For that reason the anthropics/claude-quickstarts repository ignores the file that records their IDs. The quickstart's README says that developers should handle it differently in their own projects and commit it there. The file in question, written by the `ant apply` command, is `claude-lock.json`.